**The body of a `SKILL.md` file**

The body is the part of a `SKILL.md` file below the frontmatter, which is the opening block between `---` lines. It holds the instructions that the agent follows when the Agent Skill activates. In the `roll-dice` skill, the body directs the agent to generate a random number with a terminal command, taking the number of sides from the user's request. Part of that body reads:

````markdown
To roll a die, use the following command that generates a random number from 1
to the given number of sides:

```bash
echo $((RANDOM % <sides> + 1))
```
````